After a night on call, a site reliability engineer counts the minutes lost between an alert firing and a person acting on it. She asks how companies with very strict uptime expect to close that gap.

According to Anthropic's customer case study, Stripe maintains 5.5 nines of reliability, and Scott MacVicar, its developer infrastructure team lead, sees AI agents as the path to even higher standards. "If we rely on a human doing something, those are measured in minutes. If we have an agent doing it, we can measure that in seconds," he said. At the time of the case study, his team was exploring Claude's agent SDK, a software development kit, to build specialized tools for incident detection and resolution. The work was exploratory. It matters to Stripe because downtime directly affects its customers' revenue.